Ten turns into a conversation, Claude Haiku 4.5 carried only the most recent turn's thinking blocks, while Claude Haiku 5.5 carries those of all earlier assistant turns and counts them as input. A developer comparing usage between the two models will see a gap larger than the tokenizer change alone can explain. The Claude Platform feature that takes the older blocks out of context is thinking block clearing.